Before backing an AI project, a board member at a financial firm asks a simple question: which known institutions have already done this, and where can their experience be read? Anthropic's deployment guide for financial services includes customer stories from four companies: AIG, Commonwealth Bank of Australia, IG Group, and Moody's. Anthropic introduced the guide on May 5, 2026 in an article titled "Deploying Claude across financial services," describing it as an account of how financial firms use Claude to compress their most time-consuming work. The board member would find the four stories in the same document as a product matrix, 10 pre-built finance agent templates, and a three-phase adoption playbook.